# Timeline: Winning Back a Quiet Customer

For a customer who has gone quiet, the outreach-composer skill in Anthropic's Small Business plugin prescribes a re-engagement sequence of 3 messages over 4 weeks. Each message has a ceiling, which is its maximum word count.

**Day 0, ceiling of 90 words.** The first message acknowledges the gap honestly and makes no pitch. The skill is firm that it must not sell: customers often go quiet for a reason, and a pitch confirms that they were right to. The message asks what happened, and the question has to be sincere.

**Day +10, ceiling of 80 words.** The second message describes what has changed since, for example a new service, new hours or a new capability.

**Day +28, ceiling of 70 words.** The last message offers a specific, time-bound reason to come back.

**At any point, if a reply arrives.** The sequence stops on any reply, and an out-of-office message counts until it expires. In the skill's view, a follow-up landing after someone has already answered is the clearest possible sign of automation. The medium follows the other person's lead, so someone who replied by text is followed up by text, and two messages never go out within the same 48 hours.

**At any point, if the reply is a complaint.** The sequence stops and the matter goes to one of two other skills, `review-reputation` or `ticket-deflector`. Selling on over a complaint is how a quiet customer becomes a public review.

**After any stop.** The reason is recorded, because the next run needs to know it. The skill regards contacting someone the owner already burned as worse than not contacting them at all.